**Where is the button to upgrade to Claude Pro hiding? I'm logged in on the web and I've been clicking around the chat screen with no luck.**

It is in your billing settings. While signed in at claude.ai, click your initials or name in the lower left corner, and select "Settings" from the menu that opens. From there, go to Settings > Billing and click the "Upgrade plan" button. The direct address of that billing page is claude.ai/settings/billing.

Clicking "Upgrade plan" takes you to the upgrade page at claude.ai/upgrade, where "Get Pro plan" begins the purchase. These steps are for individual consumers buying Pro. An organization that wants Claude for its team should look at the Team and Enterprise plans.